**Questions and answers on "The enterprise AI transformation guide for retail"**

*Does Anthropic's guide treat AI in retail as a future prospect?*

No. Its foreword says AI is already transforming retail operations. It points to lower inventory carrying costs (what a retailer spends holding stock), achieved through better demand forecasting, and to higher on-site conversion rates (the proportion of visitors who make a purchase), achieved through personalized experiences.

*Which kinds of AI work does the guide help a retailer look for?*

It aims to teach leaders how to identify high-impact use cases that are specific to retail. The foreword's examples are customer service automation, content generation, demand forecasting and inventory optimization.

*In what order does Anthropic suggest proceeding?*

Its structured approach has three steps. A retailer first lays the foundation with stakeholder alignment and governance. It then launches strategic pilots, or trial projects, designed for quick, impactful wins. Finally, it scales what works while building organizational capability.

*What does the guide promise about pilots in particular?*

Readers are meant to discover how to structure a pilot to do two things at once: demonstrate value quickly and build organizational capability.

*Does it address staff and teams as well as technology?*

Yes. The foreword says readers will come to understand "proven approaches for managing change, AI upskilling, and driving adoption across diverse teams." The word "proven" is the guide's own description of those approaches.